Everything in the realm looks correct for a meal-kit company's order-tracking agent: the user is linked, the roles are assigned, and all test changes are undone. A tool call that should succeed still fails, and the session's deployment log shows an `answer` of `invalid_client`.

When Keycloak accepts the workload authorization grants signed by a self-hosted Claude Managed Agents deployment, the clocks can be the cause of this. The same holds for an `answer` of `invalid_grant` on a call that must work. Keycloak's clock and the clocks on the deployment's servers must differ by less than 30 seconds, so compare them and correct any gap of 30 seconds or more.

One case is expected: `invalid_grant` is the required result while the **Custom audience mapping** value is deliberately changed for a test. After fixing a failed test, repeat every test, with a new session for each call.